**Why replies may arrive whole in the assistant-ui Managed Agents quickstart**

If the spreadsheet analyst in the assistant-ui × Claude Managed Agents quickstart delivers each reply in one piece rather than token by token, the app is still working as designed. Streaming depends on a gate that is set per organization, and without it the quickstart follows identical code and shows complete messages. The gated feature sends best-effort fragments that are never stored. It belongs to the Managed Agents update dated 2026-07-01 and is called token previews, or `event_deltas`.